The `AnthropicBedrockMantle` client belongs to one of two Amazon Bedrock integrations that Anthropic documents separately, the one titled Claude in Amazon Bedrock. It identifies Claude models with IDs that carry the `anthropic.` prefix. The guide at `https://platform.claude.com/docs/en/build-with-claude/claude-in-amazon-bedrock.md` shows the client for each SDK language and explains the auth paths, which features are available and which regions apply. The other integration, which goes through `bedrock-runtime`, has a different client and a guide of its own.